A drone manufacturer relies on Claude Fable 5.1 both to debug flight-controller firmware and to draft routine changelog entries. One configuration serves both jobs, which feels too slow for changelogs and possibly too shallow for the worst firmware bugs.

Effort, set through `output_config.effort` in the Messages API, trades thoroughness against token use. Claude Fable 5.1 supports all five levels: `low`, `medium`, `high`, `xhigh` and `max`. The place to begin is `high`, the default. The most capability-sensitive agentic and coding work, such as the firmware debugging, can step up to `xhigh` or `max`. Routine or latency-sensitive work like the changelogs can step down to `medium` or `low`, once the team's evals show that quality holds.

At `high` and above, `max_tokens` should be large. It is a hard limit on total output, and thinking and response text both count against it.